Small artifacts get embedded in a hillclimb report at build time, while big ones do not. For an artifact given by path, the claude-api skill's state schema v2 inlines anything under 2 MB as a `data:` URI and substitutes a download chip for larger files. Such a path is written relative to the flow root, in the `ref` field of the `Attachment` object. The same field can also hold a `data:` URI or a URL.

```json
{ "ref": "inputs/floorplan.pdf", "alt": "Floor plan" }
```